Moving money and sending anything out both need the user's yes first, whichever skill is in use. That is the claim made in a Claude marketplace listing for a plugin whose finance skills deal with matters such as bills due, payment approvals and replies to a bank. The claim is the listing's own, and the plugin that it describes is Orla Finance Ai Recipes.